Crediting a team, linking to docs and tagging a Claude Code plugin for discovery all happen in its manifest, `plugin.json`. Credit goes in the `author` object, where only `name` is mandatory and `email` and `url` may be added. The documentation link goes in `homepage`, which has to parse as a URL; the link to the code goes in `repository`, which gets no validation. Discovery tags form the `keywords` array, an SPDX identifier like `Apache-2.0` or `MIT` fills `license`, and a brief summary of what the plugin offers fills `description`.